# Troubleshooting hook decisions in the Claude Agent SDK

These entries cover hook callbacks registered through the `hooks` option in the Python or TypeScript Claude Agent SDK. A matcher is the pattern that filters when a callback fires.

**My hook on an MCP tool never fires.**
Check the pattern. MCP tools are matched as `mcp__<server>__<action>`. The server part comes from the key in your `mcpServers` configuration and has to be spelled as the MCP tool naming convention describes. For a server keyed `tickets` with an action named `create`, the matcher is `mcp__tickets__create`.

**My hook returned `"allow"`, but the call was denied or sent for approval.**
Another `PreToolUse` hook may have answered differently. Conflicts resolve in a fixed order: `deny` outranks `defer`, `defer` outranks `ask`, and `ask` outranks `allow`.

**My `'Bash'` hook fired for something that wasn't a Bash command.**
On Claude Code v2.1.314 or later, a `'Bash'` matcher also covers Monitor commands on the `PreToolUse` and `PermissionRequest` events. The callback may deny a Monitor command, but it has no power to approve one.

**The turn ended with `stop_reason` set to `"tool_deferred"`.**
A `PreToolUse` hook returned `permissionDecision: "defer"`. That decision ends the turn with such a result message so that you can resume the call later. Given the priority order, a `defer` takes effect even if other hooks returned `ask` or `allow`.

**My guard ran, but the operation went ahead anyway.**
Look for `async: true` (TypeScript) or `async_` (Python) in the return value. An async output lets the agent proceed without waiting, so it can't block, modify or inject context. Reserve it for side effects such as logging, metrics, webhooks or notifications. A guard should rely on the default behavior, in which the agent waits for the hook, and return its decision directly.